The ticket on a ski-resort snow-report app reads "have the model run in American data centers," and a developer closes it by binding the workspace to `us-east-2`. That doesn't settle it. On Claude Platform on AWS, the Anthropic-operated service reached through an AWS account, a US AWS region does not pin where model inference runs.

The setting that does is the inference geography. With the US geography, inference stays within US data centers, and a 1.1x pricing multiplier applies. The developer adds `inference_geo="us"` to each request, as in this Python call, or configures a workspace default:

```python
from anthropic import AnthropicAWS

client = AnthropicAWS()
message = client.messages.create(
    model="claude-sonnet-5-6",
    max_tokens=1024,
    inference_geo="us",
    messages=[{"role": "user", "content": "Write today's snow report."}],
)
```

Only Claude 4.6 and later models support `inference_geo`. Earlier models return a 400 error.